To work out the environment variable for an email setting in self-hosted Claude Managed Agents, uppercase the setting name, swap its dot for a double underscore, and add the prefix `CMA_`. The seven results are:

| Setting | Environment variable |
| --- | --- |
| `mail.host` | `CMA_MAIL__HOST` |
| `mail.port` | `CMA_MAIL__PORT` |
| `mail.from` | `CMA_MAIL__FROM` |
| `mail.recipients` | `CMA_MAIL__RECIPIENTS` |
| `mail.username` | `CMA_MAIL__USERNAME` |
| `mail.password` | `CMA_MAIL__PASSWORD` |
| `console.url` | `CMA_CONSOLE__URL` |

Deployments on Docker Compose or Kubernetes keep everything except the password in the settings file.